# Design note: shaping output on Claude Fable 5.2 and Claude Mythos 5.2

**Goal.** An extraction service on the Messages API needs replies in a predictable shape. This note records which techniques are usable with `claude-fable-5-2` and `claude-mythos-5-2`, which follow the same request rules.

**Prefill is rejected.** Prefilling means supplying the start of the assistant message, such as an opening brace, for the model to continue. Both models return a 400 error for it, as Claude Fable 5.1 does. The service states the format in system prompt instructions.

**Forced tool calls are rejected.** A design that obtains structured data by compelling a tool call can't be used. Tool choice `{type: "any"}` and tool choice `{type: "tool", name: "..."}` each produce a 400 error, which is again unchanged from Claude Fable 5.1. The service may send `{type: "auto"}`, the default, or `{type: "none"}`.

**Sampling parameters are left out.** The request builder doesn't send `temperature`, `top_p`, or `top_k`.

**Structured outputs depend on the organization.** This feature includes strict tool use (`strict: true`) and JSON outputs (`output_config.format`). Where an organization uses customer-managed encryption keys (CMEK), neither form is available for these two models, matching Claude Fable 5.1. Requests made in such an organization should drop both settings, and the calling code validates what comes back.

**Decision.** The service describes the format in the system prompt and keeps tool choice at `auto`. When it runs in a CMEK organization, it omits `strict: true` and `output_config.format` and checks each reply with its own validation code.